**A new hire on a standard Mac account got an administrator prompt for a Claude Desktop update before even signing in. We manage settings through the admin console. Expected?**

Yes, that can happen. In a third-party (3P) deployment where Claude Desktop uses a bootstrap server or the admin console, macOS can ask a standard user for an administrator's name and password before an update installs. This lasts until the app has downloaded the server's or console's configuration once for that user. The time before the user's first sign-in is one example.

It applies even on Macs with the `.pkg` of Claude Desktop 7.37095.0 or later, which otherwise gives standard users automatic updates with no administrator prompt. Macs that several people use can prompt for a separate reason.